**Is there any environment setting that gives a restricted sandbox unfiltered access to the Go proxy?**

The host allowlist can't do it. In a Claude Managed Agents cloud environment (beta) with `limited` networking, Go's module services and sites, including `proxy.golang.org`, `goproxy.io` and `go.dev`, accept only some `GET` and `HEAD` requests. Adding them to `allowed_hosts` leaves that restriction in place.

A second list is also outside your control. `proxy.golang.org` and the checksum service `sum.golang.org` fully serve most modules that live on a well-known public host, for example `github.com`, `golang.org` or `k8s.io`. Anthropic maintains that list of module hosts, and entries in `allowed_hosts` have no effect on it. For modules hosted elsewhere, the proxy returns only versions it has already cached.